**Progress that stops at the train split**

Say a prompt rewrite for a Claude-powered app fixes several failing cases on the train split, yet the test split scores no better than before. The rewrite was fitted to the exact cases that the analyzer subagent had read, and the benefit did not carry to other cases. `/claude-api hillclimb` calls this overfitting. The rewrite is taken out, and the next round tries another approach to the same problem. The result that counts at the end is the test-set delta versus the starting point.